`skills/oauth/references/granular-scopes.md` is an OAuth reference file in the Zoom plugin, which lives under `partner-built/zoom-plugin` in Anthropic's knowledge-work-plugins GitHub repository. The file is titled "Granular OAuth Scopes" and consists of tables that pair each Zoom API endpoint with the granular OAuth scopes listed for it. It credits developers.zoom.us/docs/integrations/oauth-scopes-granular/ as the origin of its content. Among its Zoom Phone tables are a group headed Sites and a group headed Users.